About 4 minutes is how long Claude-written code waits for a tool's answer in the Claude Messages API. A short job fits: send one final result on completion. For a job that will outlast the wait, reply in time with one final result stating that the work is still going, and let Claude fetch the output from a later call, such as one to a status-reporting tool. These two choices replace a running result, which isn't accepted for calls made by programmatic tool calling.